**Cheat sheet: the three explicit authentication settings in C# and Rust**

The C# and Rust SDK clients for Claude Models on Google Cloud (Anthropic managed) use Application Default Credentials (ADC) unless you configure something else at creation. Three settings change that.

| Purpose | C# | Rust |
| --- | --- | --- |
| Supply tokens yourself | `GoogleCloudClientOptions.TokenProvider` | `Auth::token_provider()` |
| Pass a Google credentials object | `GoogleCloudClientOptions.GoogleCredential` | `.auth(credentials)` |
| Send no token | `GoogleCloudClientOptions.SkipAuth` | `.auth(Auth::None)` |

**Supplying tokens.** A token provider is a function or token source that returns an access token. Expect it to be called for every request, and build caching and refreshing into it, since the client leaves both jobs to you.

**Passing a credentials object.** This setting ranks second. The client looks for a token provider, then a credentials object, then ADC, and takes whichever it meets first. In C#, setting `TokenProvider` alongside `GoogleCredential` therefore means that the provider is used. Java calls the same option `.googleCredentials()`, and Go doesn't have it.

**Sending no token.** Skipping authentication suits a deployment whose requests pass through a proxy that attaches the token. The client then leaves out the `Authorization` header. This setting can't be combined with the credential options, so a C# client with `SkipAuth` set shouldn't also be given `TokenProvider` or `GoogleCredential`. Colleagues working in other languages know it as `skip_auth` in Python, `skipAuth` in TypeScript and PHP, and `SkipAuth` in Go.